**List RBAC Group Claude Code Managed Settings (Claude beta API)**

List RBAC Group Claude Code Managed Settings is a Claude beta API endpoint that returns the RBAC Groups which have Claude Code managed settings. The groups are sorted by precedence, so the group with the highest precedence is the first entry in the list.

```
GET /v1/organizations/claude_code/managed_settings/rbac_groups
```